**Checking scope before running the Rust MCP client**

Order is flexible in Rust, but methods and free functions have to be placed at the correct scope. Anyone assembling the Rust client from the Model Context Protocol (MCP) "Build an MCP client" tutorial should confirm placement before running it. `main`, `convert_tools` and `block_type` stand outside any `impl` block. `user` and `assistant` are methods of `impl Message`. The seven methods `new`, `validate_tool_output`, `connect_to_server`, `process_query`, `request_model`, `chat_loop` and `cleanup` share one `impl MCPClient` block, which closes after `cleanup`. All of this lives in `src/main.rs`, verified by running:

```bash
cargo fmt --check
cargo check
```